Priya, an Owner on her company's Claude for Teams plan, pastes a hook for an event she found in the Claude Code documentation into the organization's settings JSON on claude.ai. The editor underlines it and reports `Errors detected in schema`, and she is about to delete the block.

She may not need to delete it. The editor at **Organization settings > Claude Code > Managed settings** holds server-managed settings, the configuration that Claude Code clients fetch from Anthropic's servers on Teams and Enterprise plans. The editor's schema can lag behind Claude Code releases, so it can flag something valid.

Priya checks two things about the underlined part: that it is a documented setting value or hook event, and that it isn't a duplicate key. If both hold, she clicks **Save with errors**. Claude Code validates the settings itself when it loads them.